# The `BetaClaudeTagBundleDomain` object

`BetaClaudeTagBundleDomain` is the object returned by the beta Claude API's Create Bundle Domain endpoint. It represents a network rule of a Claude Tag Bundle and has the fields `type` (always `"bundle_domain"`), `id`, `action`, `bundle_id`, `match`, `read_only`, and the date-times `created_at` and `updated_at`. `read_only` is true when this API cannot update or delete the Bundle Domain.

```json
{
  "id": "apr_01SvpyRQK3nN6eH9uhRA7n1q",
  "action": {"type": "allow"},
  "bundle_id": "capp_011CZkZjLP1cWxj5EtMmdgbq",
  "created_at": "2026-12-01T17:00:00Z",
  "match": {
    "condition": null,
    "hosts": ["example.com"],
    "methods": ["GET", "HEAD", "OPTIONS"],
    "path_patterns": ["^/docs(/|$)"],
    "ports": [443]
  },
  "read_only": false,
  "type": "bundle_domain",
  "updated_at": "2026-12-01T17:00:00Z"
}
```